A bound of three iterations, written `max_iterations: 3`, is the single quiet cost default applied when a founder builds a Claude Managed Agents agent through this Claude Code skill. The founder is told that runs cost cents, is not taken through setting a spend limit, and has no required Console task for it. This "No spend-limit step" decision is recorded in the CLAUDE.md of anthropics/launch-your-agent for the launch-your-agent skill.